The AI use policy lookup skill in the Claude for Nonprofits plugin needs access to the organization's signed policy. Save the policy where staff can already reach it, such as a shared Drive folder or the intranet. The first time someone asks a policy question, Claude asks where the policy lives. The person points Claude at the document through a connector or drops it into the chat. If memory is on, Claude remembers it for next time. The plugin is installed by default for verified nonprofits and requires Skills and Cowork to be on.